To save effort, an open-source database project's maintainer considers a catch-all rule, so that any GitHub Actions workflow reaching its benchmark-analysis agent server gets basic access.

GitHub Actions signs tokens for all its customers under one `issuer_url`. On a self-hosted Claude Managed Agents server, that leaves the issuer entry's `roles` list as the only thing keeping outsiders out. The entry, under `auth.issuers` in the settings file, has to name allowed callers exactly. The ID below is an example value:

```yaml
groups_claim: repository_owner_id
roles:
  - group: "4815162"
    role: user
```

`groups_claim` names a claim whose values only your own callers hold. Each allowed value appears in quotes as a `group`, with no `*` or `?`. Every other `roles` entry must be deleted, and `default_role` must stay unset. The same rules apply to any provider shared with other organizations, such as Google.